Descriptive, with the identifier `descriptive`, is the claude.ai Security posture result meaning that a control has no rating. It covers three groups: information-only controls (those with no recommended value, such as `allowed_invite_domains`), controls that do not apply, and controls that could not be read. An attestation, which is a person's recorded statement about the control, does not turn a Descriptive control into a rated one.